Not all latency changes to a Claude API workload are compatible. A message thread, a lever that avoids re-sending the conversation, excludes certain other changes, so a set containing both the thread and one of those changes can't run. When many changes are being weighed on an eval, incompatible ones are kept out of the same set and measured in separate sets. A measured latency search refers to these separate sets as alternative combinations.